An on-call reliability engineer inherits a coding agent that runs on AWS. He can't find any output from its container, and he also wants a regular sign that it is still alive.

The deployment comes from riv2025-long-horizon-coding-agent-demo, Anthropic's archived AWS re:Invent 2025 demo repository. According to its LEARNINGS.md, CloudWatch Logs work only after two fixes. The first is `logs:*` IAM permissions. The second is a `-DEFAULT` suffix on the log group name in the OTEL config, the environment variables that tell the log exporter where to send logs. AgentCore creates the group under this name, where `<RUNTIME_ID>` is the AgentCore runtime ID:

```
/aws/bedrock-agentcore/runtimes/<RUNTIME_ID>-DEFAULT
```

With the suffix missing, CloudWatch received no container logs even after the permissions were corrected. The sign of life is a separate signal, the CloudWatch Metrics heartbeat, which relies on `cloudwatch:PutMetricData` being in the CDK policy.